**Default reach of a credential added on the Claude's connectors tab**

**Claude's connectors**, the tab under **Organization settings > Claude Tag**, is where an admin adds a service such as BigQuery to Claude Tag. The first credential added there for a given service is on in every workspace and channel as soon as it is saved. An admin who wants narrower reach has to look into where the new connector applies before saving it.